The LSEG Connector, which the Claude marketplace lists for London Stock Exchange Group's market data, has three tools whose names carry the `qa_` prefix:

```
qa_ibes_consensus
qa_macroeconomic
qa_company_fundamentals
```

Its listing also names `insight_headlines` and `tscc_historical_pricing_summaries`, so headlines and historical pricing summaries appear alongside the consensus, macroeconomic and company fundamentals tools.